**Choosing a Claude model for a turn that spans several requests**

An application that needs one Claude turn to pause and continue in a later request has to pick a model that supports this. The choices are `claude-opus-4-8`, `claude-haiku-5-5`, `claude-sonnet-5`, `claude-sonnet-5-5`, `claude-sonnet-5-6`, `claude-opus-5`, `claude-opus-5-5`, `claude-opus-5-6`, `claude-mythos-5`, `claude-fable-5`, `claude-mythos-5-1`, `claude-fable-5-1`, `claude-mythos-5-2` and `claude-fable-5-2`. Only one Haiku model appears among them, and `claude-opus-4-8` is the only one numbered below 5. Together they make up the supported model list for the Claude API's Resumable Messages beta.